A developer who wants stronger reasoning from Claude 4.6 or a later model, or from Claude Haiku 4.5, may be tempted to script every step of the solution in the prompt. Such a step-by-step plan often performs worse than a short, broad request, since Claude frequently reasons better than the procedure a human would prescribe. The recommended practice is to prefer general instructions over prescriptive steps, with wording as simple as "think thoroughly."